Setting up a pipeline for a dental supply wholesaler, a developer has to decide which identifier and which secret the job needs before it can configure Claude in Slack. The team's vault holds several Anthropic keys with vague labels.

For Claude Tag, a beta limited to Claude Enterprise organizations, the `anthropics/anthropic` Terraform provider needs two values that belong together. The provider block takes the Claude Enterprise organization's ID in `organization_id`. To find it, make that organization active in claude.ai and open **Settings > Account**, where it appears as **Organization ID**. The second value is an Enterprise Admin API key for the same organization.

Picking a key from the wrong organization doesn't go unnoticed. A check called the organization pin stops the provider when the key belongs to an organization other than the one in `organization_id`.